Whether files get touched matters to the developer of a train-timetable assistant on the Claude API, who sometimes wants fixes and sometimes only an opinion. With `/claude-api latency-optimize`, a subcommand of the claude-api skill, the wording of the request settles it.

A request for changes already permits edits to the working tree:

```
/claude-api latency-optimize make it faster
```

An idea to try or "find what you can" has the same effect. Those edits are left uncommitted and are made one at a time, or each as its own patch, so any one can be reverted alone. The bare subcommand, a question, a request for links or "change nothing" gives no such permission; the workflow describes the diff and offers it. Permission to edit does not extend to spending or committing, which each need their own yes.